Whenever her agency opens a new client channel in Slack, an operations lead named Yuki copies the same Claude instructions into it by hand from a text file, then adds a few lines specific to that client. With forty channels, the copies have started to drift apart.

The copying is unnecessary in Claude Tag, the second generation of the Claude app in Slack, because scopes inherit downward. A scope is a level that Claude's settings can target: all of Slack, one workspace, or one channel. A channel receives its workspace's settings plus any settings of its own. Yuki, as an Owner or a Claude Tag admin, puts the shared instructions on the workspace once. Each client channel in that workspace gets them through inheritance, and she adds only the client-specific lines at the channel level.